**I'm a product manager, not an engineer. My understanding is that an Agent Skill is basically a folder of files, so someone like me could make one. True?**

True. Anthropic kept Agent Skills simple on purpose, because files are a universal primitive that works with tools people already have. A skill can be versioned with Git, stored in Google Drive, and shared with a team. This is Anthropic's example of a skill folder:

```
brand-style-guidelines/
├── SKILL.md
├── docs.md
├── slide-decks.md
└── apply_template.py
```

In a January 22, 2026 article, Anthropic reported that this simplicity opens skill creation to non-engineers, and that product managers, analysts, and domain experts were already building skills to codify their workflows.